Designing the schema for a marathon-training coach app, a developer has to decide where a returning runner's long-lived Claude login credential lives and what happens when a second one arrives.

In sign-in with Claude (beta), that credential is a refresh token, which gets a new ID token without sending the user back to Claude. With **Offline access** turned on in the app's **Permissions** tab and `offline_access` in the requested `scope`, the token response adds a `refresh_token`. That response comes from the step where the back end sends the code and code verifier to `auth.claude.com`, and the app keeps the token.

Saving happens in the final step, when the account is created or linked. The app stores the `refresh_token` with the user's `sub` and replaces any earlier refresh token, so a repeat sign-in overwrites the stored value.